Switching idle cleanup off in self-hosted Claude Managed Agents suspends the deletion of idle sessions' `/workspace` files, but it doesn't pause the idle clock. Each day that cleanup is off is still added to a session's idle time. When the limit is applied again, every session already beyond it can lose its `/workspace` files within minutes. Make copies of anything that you want to keep first, and restore the limit afterward.